An IT coordinator keeps an inventory of the add-ons that her colleagues use with Claude. A buyer in the office has asked for a shopping rewards plugin, and the inventory form has a field for how many tools it brings and what each is called.

The Paybooc page in the Claude marketplace on claude.com lists a single entry under "Tools":

```
paybooc_search_shopping_cashback
```

She records one tool, with exactly that name, in lowercase with underscores. For the description field, she can use what Paybooc says about itself. The plugin suggests Paybooc Shopping Rewards links to partner online stores, along with each store's reward rate and a QR code for PC, and it needs only a product name. It does not sell products, process payments or look up prices.